**Q: A coworker told me the Claude Academy Bedrock course is just lessons, with nothing to test you and nothing to show for finishing. Is that right?**

That is mistaken on both counts. The "Claude with Amazon Bedrock" course on Claude Academy (academy.claude.com) includes eight quizzes and has a completion badge. Seven of the quizzes close out a module: Working with the API, Prompt evaluations, Prompt engineering, Tool use, Retrieval Augmented Generation, Features of Claude and Model Context Protocol. The Agents module has no quiz of its own. The eighth and last quiz is the final assessment quiz, which follows the Agents lessons at the end of the course.